After a full review, a litigation support manager knows that every file in her set has been checked for privilege. She wants a timeline without flags cluttering each row. The `/chronology` skill in Anthropic's claude-for-legal repository asks about privilege screening before extracting, and her answer is posture A, "All sources cleared."

Posture A applies when the user has already screened the sources. Claude then extracts events without adding privilege flags. The skill describes the resulting output as being in a discovery-ready posture. One marking remains, however: the chronology is still marked work product. If some of her files had not been screened, the matching choices would be posture B, for mixed or not-yet-screened sources, or posture C, which pauses the skill until screening is done.